Schema trouble on Claude Sonnet 5.6 can show up at two points: when the Claude API receives the request and when the response ends. At request time, a 400 error greets most keywords from outside JSON Schema, so a `nullable` entry tolerated by Claude Sonnet 5.5 should be deleted or replaced. At response time, an occasional output doesn't conform to the schema and can carry `schema_enforcement_failed` as its stop reason, a new value; on Amazon Bedrock an error takes its place. The features affected by both changes are structured outputs and strict tool use.